**Q: Our auditors care about separation of duties. My understanding is that when Claude writes code and also reviews PRs, a person still has to sign off on the merge. Is that how Anthropic describes it?**

Yes. Anthropic's AI-native SDLC playbook (August 21, 2026) says that putting AI in the PR review loop preserves separation of duties, because the agent that wrote the code has no way to approve it. Approval comes from a human through branch protection, and that person uses the review findings to inform the decision. For the audit trail, the playbook points to the pull request itself. The review policy in REVIEW.md applies to all PRs, and the findings, the fixes, the ratings of findings and the approvals are all logged in the PR history, which makes the PR the audit record.